**Prefix check coverage: platform, author, and target**

The prefix check, which compares a resent thinking block's recorded prefix with the `system`, `tools`, and messages now before it, runs on the Claude API and on some cloud platforms. It covers a block only if a model with preserved thinking, such as Claude Fable 5.2, produced it and the request also goes to a model with preserved thinking. On the Claude API, other models, Claude Opus 5 being one, don't run the check, and blocks they produced fall outside it.